**Checking for a specific Cyber Verification Program tier**

To learn whether an end customer has Red Team Access on the Claude API, read the status of tier `b` itself; `a` is Specialized Access and `c` is Defense Access. The overall status is not enough, because a profile holding only the Cyber Verification Program's access to earlier models reads `"status": "active"` with all three tiers `"inactive"` and `requirements` set to `null`. Anthropic's Create User Profile sample returns that state, along with a `null` `programs.efs`. These values live in the user profile's `programs.cyber` object, served when the request has no user-profiles beta header.